**One model list for three mid-conversation features**

Mid-conversation system messages, turn-scoped reminders marked `clear_at: "next_user_message"`, and `tool_addition` / `tool_removal` blocks all change a Claude API conversation while preserving the prompt cache, and the same models support all three. They are Claude Opus 4.8, 5, 5.5 and 5.6, Claude Fable 5, 5.1 and 5.2, Claude Mythos 5, 5.1 and 5.2, Claude Sonnet 5.5 and 5.6, and Claude Haiku 5.5. Reminders additionally need beta `mid-conversation-system-clear-at-2026-08-21`, and tool blocks need `mid-conversation-tool-changes-2026-07-01` or `inline-tools-2026-09-15`.